**"Dynamic workflow size" setting in Claude Code**

"Dynamic workflow size" is a setting that Claude Code 2.1.202 (July 6, 2026) added to the `/config` menu. It controlled how large Claude generally makes dynamic workflows, measured by agent count, with small, medium and large as the choices. The setting was introduced as an advisory guideline and not as an enforced cap, so the chosen size described what Claude generally aims for and did not place a hard limit on the number of agents.